**How to install and configure the Finance & Accounting plugin**

Anthropic's Finance & Accounting plugin, from the anthropics/knowledge-work-plugins repository on GitHub, helps with month-end close, journal entries, account reconciliation, financial statements, variance analysis and SOX audit support. It was designed mainly for Cowork, Anthropic's agentic desktop application, though Claude Code can run it too.

**Step 1: Install it.** Two commands are needed, in this order. The first adds the marketplace, and the second installs the plugin, which is named `finance`.

```bash
claude plugin marketplace add anthropics/knowledge-work-plugins
claude plugin install finance@knowledge-work-plugins
```

**Step 2: Add data sources.** The plugin works best when it is connected to your financial data through MCP (Model Context Protocol) servers. Open `.mcp.json` in the plugin directory and add your servers to its `mcpServers` section. With ERP (enterprise resource planning) and data warehouse servers connected, the plugin can pull financial data automatically. If you have neither, you can paste data or upload files for analysis.

**Step 3: Check the recommended categories.** The `recommendedCategories` field names seven types of integration that enhance the plugin:

| Category | Purpose |
|---|---|
| `erp-accounting` | General ledger, subledger and journal entry data |
| `data-warehouse` | Financial queries and historical data |
| `spreadsheets` | Workpaper generation |
| `analytics-bi` | Dashboards and KPI data |
| `documents` | Policies, memos and support |
| `email` | Sending reports and requesting approvals |
| `chat` | Close status updates and questions |